# Questions a cloud team asks before hosting an EFS bucket

A company that offers Claude to its customers may register an S3 bucket that one customer holds for Enterprise Frontier Safeguards (EFS). These answers are for that customer's AWS team.

**What will appear in our account?**
One CloudFormation stack creates a bucket for retained data, transcripts and review files, a KMS key for it, and seven IAM roles for Anthropic to assume.

**Why seven roles if we use only some of them?**
The full set ships in every stack so that changing what the bucket keeps never requires a stack update.

**What do we owe the company, and when?**
Send your AWS account ID, the bucket name and the region before you deploy. Report back once the deploy is finished. Pressing **Test setup** in the Claude Console is the company's job.

**Can Anthropic alter our answers to review cases?**
No role in the stack can write, change or delete your responses. Your own people write them under `review-responses/`, which takes `s3:PutObject` on `review-responses/*` and both `kms:GenerateDataKey` and `kms:Decrypt` on the key. Stick to the bucket's default encryption, because a response under another KMS key is unreadable to Anthropic.

**How do our people read the files?**
In their own IAM policies, allow `kms:Decrypt` on the key, `s3:GetObject` under `transcripts/`, `review-cases/`, `review-responses/`, `review-summaries/` and `review-notices/`, and `s3:ListBucket` confined to those folders by an `s3:prefix` condition. Earlier versions take `s3:GetObjectVersion` and `s3:ListBucketVersions` as well. Grant nothing in S3 beyond these folders, as retained data is encrypted with that same key.

**What is left if we leave?**
Deleting the stack stops Anthropic's access. You keep the bucket with its policy and lifecycle rules, you keep the key, and retained data persists until you remove it.